Claude Opus 4.7 is priced at $5 per million input tokens and $25 per million output tokens, written as $5 / MTok and $25 / MTok, where MTok means one million tokens. These are the base prices. Requests sent through the Batch API receive a 50% discount that covers both input and output, which brings Claude Opus 4.7 to $2.50 and $12.50 per million tokens respectively.